`request_id` and `_request_id` are the two names Python code uses to read a Claude API request ID, and the outcome of the call decides which applies. When the API returns an error response, the SDK error holds the ID in `request_id`. When the request succeeds, the response object holds it in `_request_id`:

```python
client = anthropic.Anthropic()

message = client.messages.create(
    model="claude-sonnet-5",
    max_tokens=1024,
    messages=[{"role": "user", "content": "Hello, Claude"}],
)
print(f"Request ID: {message._request_id}")
```